The Statement Auditor managed-agent template in Anthropic's anthropics/financial-services repository is deployed in two steps. First, the `ANTHROPIC_API_KEY` and `NAV_MCP_URL` environment variables are exported. Then the deploy script is run with the slug `statement-auditor` as its argument:

```bash
export ANTHROPIC_API_KEY=sk-ant-...
export NAV_MCP_URL=...
../../scripts/deploy-managed-agent.sh statement-auditor
```

Example steering events for this agent, which audits pre-generated LP (limited partner) statements, are kept in the file `steering-examples.json`.